**`invoker_iam_disabled is not currently available` on deploy**

*So I tried deploying Claude apps gateway to Cloud Run with `--no-invoker-iam-check`, and gcloud came back with `invoker_iam_disabled is not currently available`. Did I mistype something, or am I stuck?*

The flag is fine. The constraint `constraints/run.managed.requireInvokerIam` is blocking it. Deploy with `--allow-unauthenticated` instead, which grants `allUsers` the `run.invoker` role so requests can reach the gateway's own OIDC sign-in. Keep `--ingress` set to limit the service to your corporate network.

That fallback can be blocked as well, by Domain Restricted Sharing through `constraints/iam.allowedPolicyMemberDomains`. If both flags are rejected, run the gateway on GKE rather than Cloud Run. The GKE track exposes the gateway at the network layer and needs no `allUsers` binding.